A logistics company runs several C# services that use Claude to sort incoming freight emails. The platform lead has a ticket that reads "get onto Claude API version `2026-10-21`" and needs to tell each service owner which package version to install.

The number to give them is 13.0.0. That release of the Anthropic C# SDK, the `Anthropic` package on NuGet, is the first to use API version `2026-10-21`. A service on any earlier release is not yet sending its requests with that API version.

Each request to the Claude API uses an API version, and this SDK uses the one that was current when its major version came out. A service on an earlier major version therefore reaches `2026-10-21` by upgrading to major version 13. Owners can follow the guide titled "Migrating to API version 2026-10-21" for the upgrade steps.